**Writing a multi-model router for the Claude API. Short checklist for not wrecking earlier reasoning at the handoff?**

Two rules cover it under preserved thinking. First, send identical `system` and `tools` wherever one model prefix-checks another model's `thinking` blocks. The prefix check verifies that the conversation before a replayed block is unchanged, so a prompt or tool list that varies with the route breaks it, typically as `system_rerendered`, `tool_set_changed` or `tool_schema_changed`. Second, never strip thinking on the switch; doing so can show up as `predecessor_missing`. Changing the request's `model` field is not part of the problem, since a switch by itself never fails the prefix check. When reviewing the router, search for prompts or tool lists chosen by route and for filters that remove thinking.